**Two questions a streaming client asks around a pause**

Did this block finish, and has this output arrived before? A client streaming a Claude API turn with the Resumable Messages beta gets a boolean answer to each. A block that closes unfinished is excluded from `content`, and its closing event says so:

```json
{"type": "content_block_stop", "index": 1, "incomplete": true}
```

Output that the paused response had already delivered is flagged on its delta:

```json
{"type": "content_block_delta", "index": 0, "replayed": true, "delta": {"type": "text_delta", "text": "An ind"}}
```

The answering fields are `incomplete` and `replayed`, in that order.